Once an impact assessment is submitted to a regulator, it joins the supervisory record, and a material omission or error in it turns into enforcement exposure. For that reason, submitting a DPIA to a supervisory authority, or disclosing one voluntarily in answer to a regulator's inquiry, is treated as the consequential step, while writing an internal Privacy Impact Assessment is only research and documentation. Anthropic's pia-generation skill, in the privacy-legal plugin of the claude-for-legal GitHub repository, draws this line.